Even a plain list of plugins is not certain to succeed when a Claude Enterprise organization's customer-managed encryption key is unavailable. Success is the normal outcome for Plugins API reads and lists, and `400` with `cmek_key_disabled` or `cmek_key_network_blocked` is the outcome for archive downloads, creates, version creates, and served-version changes. A library-marketplace delete can fail with `400 cmek_key_disabled`. One further response is possible for all of these requests: status `503`.